After a freelance developer moves a client's customer portal to a new web address, the embedded dialer stops signing people in. She needs an ordered set of things to check.

The Zoom plugin, a partner-built Claude plugin in the anthropics/knowledge-work-plugins repository, gives an answer pattern for Zoom Phone Smart Embed sign-in and calling failures in its phone reference. First, confirm that the approved Smart Embed domain matches the real runtime origin exactly. Second, confirm that the `origin` parameter is domain-level where that is required and is not path-mismatched. Third, verify the Zoom client's sign-in state and the account's licensing prerequisites. Fourth, add strict `postMessage` origin handling and validate the event init sequence. Since the portal's address changed, the first two checks bear directly on her case, and the other two remain if the domain and `origin` turn out to be correct.